Asked by her chief executive how many of the company's systems can be reached from the public internet, a new security lead at a media group finds that nobody can give her a number.

Anthropic's advice to "reduce and inventory what you expose," part of "Preparing your security program for AI-accelerated offense," rests on two principles. First, "you cannot defend systems you don't know about." Second, "the smaller the exposed surface, the less there is to attack."

Her task under that advice is to maintain a current inventory of every internet-facing host, service, and API endpoint. Anthropic sets the bar by what the other side can do: attackers can run automated reconnaissance, so the inventory should be at least as accurate. The listed systems should also be included in pentests (penetration tests) and red-teaming, the exercises that attack an organization's own systems to test its defenses.